A user's confirmation is required before Claude goes beyond research when drafting a device or drug protocol with the clinical-trial-protocol skill. Ahead of that question, the user sees a short summary displayed as an artifact, with four parts: what was done and found, which regulatory pathway was determined, what the clinical trial search returned, and what comes next in protocol development. This pause closes the research step of the skill, which Anthropic publishes in the healthcare plugin of its anthropics/healthcare GitHub repository.